`prefix_mismatch_behavior` for production gets its own diff, placed after all others, in a Claude API preserved-thinking migration. Such a migration removes the history edits that invalidate thinking blocks on models like Claude Haiku 5.5, one cause at a time. The production value (`"error"`, or `"drop_block"` as a stopgap) is applied only with explicit approval, and only once the slice, a set of captured conversations replayed as a test, shows zero new drops for every cause that was fixed.